Intent, meaning what a customer wants, is just one of the signals a Claude-based support ticket router can act on. Urgency, customer type, SLAs (service level agreements) or language might also affect both a ticket's destination and its priority. A developer building the automated routing system on the Claude API should consider these other criteria alongside the intent categories instead of treating intent as the only deciding factor.